Nomvula is a freelance developer building an internal assistant in C# for a small architecture studio. The assistant uses Claude, and she wants it to work with MCP, the open standard. She has started a folder of home-made glue code and wonders whether Anthropic already supplies something for this in her language.

The Anthropic C# SDK has a package for it: `Anthropic.Mcp`, which provides MCP helpers. It lives in the anthropics/anthropic-sdk-csharp workspace as its own package, apart from `Anthropic`, the core SDK. It also differs in kind from the workspace's five provider packages, which are named for Bedrock, Foundry, Vertex AI, AWS and Google Cloud.

Before writing more glue, Nomvula looks at `Anthropic.Mcp`. To see what its releases contain, she reads that package's own changelog, which carries its release notes and version history.